Before writing any hashing code, a developer at a farm-equipment telemetry company stops on one question. She has an access event as JSON, her language's serializer offers several spacing and key-order options, and she cannot tell which bytes Anthropic's log actually committed to.

Leaves of the Access Transparency transparency log use RFC 8785, the JSON Canonicalization Scheme (https://www.rfc-editor.org/rfc/rfc8785). A leaf is the log's entry for one event, and canonicalization fixes how its JSON is written as bytes. Her verifier should follow RFC 8785 instead of choosing serializer settings by trial.

Canonical JSON is only part of a leaf. The first byte of a leaf entry is the leaf version, which says which set of fields the leaf commits to, and one log can hold several versions. The log is in beta for eligible Access Transparency customers and is read through the Compliance API, and its response shapes can change.